**What N, R and $X stand for in a hill-climb budget**

`(N + 1) × R × $X` totals the spend of an eval hill-climb loop, in which a Claude-powered app is changed and re-scored round after round against a fixed eval. N counts the planned rounds, and the added 1 pays for the baseline run. R is the number of reps, meaning repetitions of the eval set. $X is the cost of a single pass over that set at one rep. The result is shown to the user when they ask about cost or set a budget.